Which Claude API traffic can wait for its results? Usage data cannot settle that, so the application's owners have to be asked before batch savings are sized. The data can still point the conversation to the right places. Recurring bursts from scheduled jobs disappear inside coarse time totals and stand out when usage is broken into shorter intervals. The setting that shortens those intervals is `time_bucket_width`, set to a finer value.